Unsynced memory edits are the price of one cleanup step on a self-hosted Claude Managed Agents worker host. After a worker process is killed, its local copy of a memory store can stay on disk and block the next attempt to mount that store. Deleting the stale directory clears the way and also discards whatever changes in it never reached the store. The log tells you when this step applies and which directory to delete, with the line `something already exists at the memory store's path`.